**Design note: one agent, many users, with Claude Managed Agents vaults**

**Goal.** Our product is a single agent that calls third-party services for each customer. We want per-user authentication without defining a separate agent for each person.

**Approach.** Claude Managed Agents offers vaults (one end user's collection of credentials) and credentials (authentication for a third-party service). Both are registered once and referenced by ID at session creation. Because the vault is chosen per session, the `agent` resource describes the product and each `session` resource corresponds to a user. This spares us from building a secret store and from passing tokens on every call, and it preserves the link between an agent's actions and the end user they were taken for.

**Calls made without a user identity.** Some OAuth-protected MCP servers may need to be called by the agent as itself. The `wag` credential type, short for workload authorization grants, handles that case, and we store no token for it.

**Access boundary.** Scope is the workspace. Any API key that has access to the workspace can reference any of its vaults or credentials when it creates a session. To cut off access, we delete the credential or the entire vault.

**Availability and retention.** Managed Agents is a beta feature whose header is `managed-agents-2026-04-01`. It runs in beta on three platforms: the Claude API, Claude Platform on AWS, and Claude Models on Google Cloud (Anthropic managed). Sessions hold state, and a transcript persists until it is deleted. Zero data retention (ZDR) eligibility doesn't extend to the feature, apart from self-hosted Managed Agents under Legacy ZDR.